The argument test matrix in the command-development skill's testing guide (Anthropic's plugin-dev plugin) lists six cases for a Claude Code slash command, written as `/cmd`, each with its expected result.

| Test Case | Command | Expected Result |
|---|---|---|
| No args | `/cmd` | Graceful handling or useful message |
| One arg | `/cmd arg1` | $1 substituted correctly |
| Two args | `/cmd arg1 arg2` | $1 and $2 substituted |
| Extra args | `/cmd a b c d` | All captured or extras ignored appropriately |
| Special chars | `/cmd "arg with spaces"` | Quotes handled correctly |
| Empty arg | `/cmd ""` | Empty string handled |